At a small architecture studio, "using AI" means something different to each partner. One hands off chores, another brainstorms with it, and a third wants to set it up to run by itself. Their planning meetings stall because they lack shared words for these habits.

Claude Academy's course "AI Fluency: Framework & Foundations" offers that vocabulary. The lesson "Why do we need AI Fluency?" names three ways people engage with AI: Automation, Augmentation and Agency. With Automation, the AI completes specific tasks based on a person's instructions, which matches the first partner. Augmentation has the person and the AI working as partners in creative thinking and task execution, like the second. Agency, the third partner's plan, means configuring the AI to work independently on one's behalf. The studio can label each proposed use with one of the three terms.